Grace tracks API spending for a small educational publisher. The developers' worksheet generator runs on the legacy Claude Haiku 4.5, and whenever a reply is cut off it makes a second call that hands Claude the unfinished text to complete. She notices that these jobs use more input tokens than the prompt's length would suggest.

The second call is an assistant prefill continuation. It resends the original user prompt and then adds the partial reply as the final assistant message. As a Claude Cookbook notebook from May 8, 2024 warned, this means being double-charged for the prompt's input tokens. The partial reply is also read once as input tokens.

Prefill continuation is only accepted on Claude Haiku 4.5. Current models such as Claude Haiku 5.5 return a 400 for it, but they accept `max_tokens` values up to 128K output tokens, so one request usually suffices.